A developer at a legal-services firm is building an internal dashboard that shows who has access to Claude across several business units. Each month she asks every unit's admin for a spreadsheet of members, roles and groups, and the files disagree with the HR system by the time they arrive.

The directory endpoints of the Compliance API replace those spreadsheets. They expose the directory side of a Claude Enterprise organization: its linked organizations, the users in each one, the roles defined on each, and its groups with their members. Groups can be role-based access control (RBAC) groups or groups provisioned through SCIM (System for Cross-domain Identity Management).

With that data she can fill the reporting dashboard and reconcile group membership against the HR system as the external system of record. The same endpoints can seed user lists for eDiscovery.